"Make it sound like us" is the feedback Tomás, a museum's communications lead, keeps giving the agent that drafts exhibit descriptions. He assumes automated checking can't help, since tone is a matter of taste rather than a checklist.

Outcomes in Claude Managed Agents (beta) can handle subjective quality, on one condition: the rubric has to pin down the bar. The rubric is the written definition of "done" that a separate grader agent checks the artifact against after each writer turn. "Engaging and on-brand" gives that grader no line to check. Tomás instead writes out what his taste amounts to, for example an opening sentence about the object itself, art terms explained on first use, and no superlatives, and he says how to verify each point. He starts the loop with a `user.define_outcome` event, and the writer revises against the grader's per-criterion gaps, up to his cap.